Hana, a backend developer at a logistics firm, has AWS access keys on her build machine but no Anthropic API key. The snippet a colleague sent her for starting an agent contains `Authorization: Bearer $ANTHROPIC_API_KEY`, and she is about to file a ticket asking for one.

If she creates the session through Claude Platform on AWS, that header is not part of the request. Calls to the beta Create Session endpoint of Claude Managed Agents (POST `/v1/sessions`) are authenticated there with SigV4, AWS's request signing scheme, in place of the bearer key. In curl, two options do the signing together:

```bash
--aws-sigv4 "aws:amz:$AWS_REGION:aws-external-anthropic" \
--user "$AWS_ACCESS_KEY_ID:$AWS_SECRET_ACCESS_KEY"
```

Hana deletes the `Authorization` line, adds these two options, and sends the request to `https://aws-external-anthropic.$AWS_REGION.api.aws/v1/sessions`. The curl example for this platform also carries the `x-amz-security-token` and `anthropic-workspace-id` headers.